Halfway through a busy afternoon, the technical lead of a catering company submits the company's AWS KMS key on claude.ai and dreads retyping everything when this appears:

```text
The encryption key couldn’t be added.
```

For customer-managed encryption keys (CMEK), the message means that the check on the key failed. **Add** on claude.ai runs the same check as **Verify** in the Claude Console, so the cause is among the verification failures for AWS KMS, Google Cloud KMS, or Azure Key Vault. On AWS KMS, these are a wrong organization ID in the `org_uuid` condition, a workspace missing from the policy, or access granted through IAM instead of the key policy.

After fixing the cause, he clicks **Add key** again, and the dialog box opens with his earlier details. He selects the checkbox, clicks **Continue**, then clicks **Add**.